**Per-keyword search in the Pinecone RAG tutorial**

Per-keyword search is the retrieval step that the Claude Cookbook's Pinecone RAG (retrieval-augmented generation) tutorial adds after its first query. That Python notebook, dated February 18, 2024 and written for claude-2.1, begins by searching the Pinecone index with the user's raw question. It then has Claude generate search keywords from the question, embeds each keyword separately, runs one index query per keyword, and pools every match into a single list. The result is a wider, more diverse search that brings back more relevant product descriptions than the single query did.